**Q: I got a prototype of my startup idea running, and I'm pretty excited. My understanding is that it's still only something to show users, and that it proves nothing by itself. Do I have that right?**

You do, according to Anthropic's Founder's Playbook for AI-native startups. The guide says a working prototype is easy to mistake for concrete evidence that you are solving a real problem, but it is not evidence of that. Its use is as a "pressure-testing prop" for conversations with potential users. Those conversations are what the guide counts as the real evidence, so your next step is to put the prototype in front of potential users and talk with them.